A 403 that names `www.example.com` can surprise a developer who already allowed `example.com` in a Claude Managed Agents (beta) cloud environment on `limited` networking. That 403 is the response to a sandbox request on port 80 or 443 whose host is not allowed. A bare hostname opens one exact host, so the `www` subdomain stays closed. Replacing the entry with `*.example.com` opens every subdomain but closes `example.com` itself. Both forms go in the `allowed_hosts` array, and neither one covers what the other matches.